**Q: In example code for Claude I keep seeing `{**client.open_telemetry, "conversation_id": "conv_42"}`. What is that line doing, and why the double asterisk?**

That expression attaches an OpenTelemetry conversation ID to a single call in the Anthropic Python SDK. It is passed to `with_options()`, which returns a copy of the client, and the request goes out through that copy:

```python
message = client.with_options(
    open_telemetry={**client.open_telemetry, "conversation_id": "conv_42"}
).messages.create(
    model="claude-opus-5-6",
    max_tokens=1024,
    messages=[{"role": "user", "content": "Hello, Claude"}],
)
```

The `**` unpacks the client's current tracing settings into the new dict before `conversation_id` is added. You need it because `with_options()` replaces the whole `open_telemetry` option, so the copy has only what that dict contains.